**Worked example: an attrition report with /people-report**

Suppose a people operations lead wants to know which teams are losing staff. With the human-resources plugin from Anthropic's knowledge-work-plugins repository installed, she uses the people-report skill. The command takes a report type as its argument (headcount, attrition, diversity, or org health), so she enters:

```
/people-report attrition
```

The skill's five-step approach then applies. First, Claude is to establish the question, here turnover by team. Second, it identifies the right data, which can be uploaded, pasted, or pulled from an HRIS (human resources information system); she uploads a file. Third comes analysis with appropriate statistical methods. The retention metrics that the skill lists fit this question: overall attrition rate, counting voluntary and involuntary exits together, regrettable attrition rate, average tenure, and flight risk indicators. Fourth, findings are presented with context and caveats. Fifth, Claude recommends specific actions grounded in the data.

The result is meant to fill this Markdown template:

```markdown
## People Report: [Type] — [Date]

### Executive Summary
[2-3 key takeaways]

### Key Metrics
| Metric | Value | Trend |
|---|---|---|
| [Metric] | [Value] | [up/down/flat] |

### Detailed Analysis
[Charts, tables, and narrative for the specific report type]

### Recommendations
- [Data-driven recommendation]
- [Action item]

### Methodology
[How the numbers were calculated, any caveats]
```

In her report, regrettable attrition could occupy a Key Metrics row with a value and a trend of up, down, or flat. The team breakdown would belong under Detailed Analysis, and Methodology would explain how the rates were calculated.